The example response of List Session Resources, a beta Claude API endpoint for Managed Agents sessions, holds two resource types in one `data` array: `file` and `github_repository`. Both objects share several fields. Each has an `id` that begins with `sesrsc_`, a `type`, a `mount_path`, and the timestamps `created_at` and `updated_at`. The two example IDs are `sesrsc_011CZkZBJq5dWxk9fVLNcPht` and `sesrsc_011CZkZCKr6eXym1gWMPdQiu`.